Jun registered `localhost:8080` as the OAuth callback for his login service. If the service ever comes up on another port, sign-in breaks, so he would prefer a clear failure over a quiet move. His docs site, by contrast, can run anywhere.

The `autoPort` field in `.claude/launch.json`, the preview server configuration for the Claude Desktop Code tab, decides what happens when the preferred port is already in use. With `true`, Claude finds a free port and uses it automatically, which suits most dev servers. With `false`, Claude fails with an error, which is right for servers tied to one port, as with OAuth callbacks or CORS allowlists.

Jun sets `"autoPort": false` on the login service's entry and `"autoPort": true` on the docs site's entry.